**I'm the estimator at our shop, and our NetSuite has several fields that all look like cost. How does the Claude for Manufacturing plant profile keep track of which is which, and of the ones we shouldn't trust?**

The Cost fields line of the `### ERP scope` section does that. In the plugin's sample, the line names the field recorded for each cost meaning and attaches notes where a meaning is unused or a field is unsuitable:

```markdown
- **Cost fields:** standard cost - not used (Standard Costing off) - average
  cost `averagecost` - last purchase `lastpurchaseprice` - purchase price
  `cost` (equals sell price on all 10 parts: not a cost basis)
```

Standard cost carries the note "not used (Standard Costing off)". The purchase price field `cost` is flagged "not a cost basis" because it equals the sell price on all of the example plant's parts. Such a field holds a price, and quoting from it gives zero margin.